The reason for a ban and its expiry time are absent from a user profile webhook payload, because these events in the Claude API's organization webhooks beta (not currently sent by Anthropic) hold IDs instead of the action or the profile. A value like `uprof_011CZkZCu8hGbp5mYRQgUmz9` names the profile and sits in `data.id`. One starting with `enac_` names the enforcement action and sits in `data.enforcement_action_id`. The event's own ID, such as `whe_4f2a9c1e7b3d5a8f0e6c2b9d1a7f3e5c`, is the top-level `id`, and `data` also carries `type` and `organization_id`.